Discord is not the decision record of the Model Context Protocol (MCP) project. When a discussion there heads toward a technical or governance decision, it must move to a GitHub Discussion. Each such decision is then written up either in a Discussion carrying the `notes` label or on the pull request of the Specification Enhancement Proposal (SEP). A Core Maintainer outcome on an SEP falls under the same requirement.